**The Synapse.org connector in Claude: what it is and what it reaches**

Synapse.org is a platform that holds biomedical data organized into projects. Sage Bionetworks built an integration that brings the platform into Claude, and it does three broad jobs. Researchers can discover biomedical data across all of Synapse, they can see how projects are structured, and authorized users can retrieve information about their data assets. The integration depends on Claude's ability to use remote connectors.

The services on offer fall into two groups: search, and retrieval of data and metadata. Search covers the whole Synapse.org platform and is meant for finding scientific data that can be reused. A researcher can ask by disease, by data type, or within a named portal:

```
Find RNA-seq datasets related to Alzheimer's disease in Synapse
```

```
Search Synapse for single-cell transcriptomics datasets
```

```
Find genomic sequencing data for plexiform neurofibromas in the NF Data Portal
```

Access to the data follows the rules that Synapse already applies. Each project defines its own access controls, and those controls govern what the connector can retrieve. Some data on Synapse are publicly available. Other data require approval from Synapse's governance team before anyone gets access, and that approval step applies when the request comes through Claude as well. A researcher who needs a dataset of the second kind obtains the approval first and then works with the data through the connector.